Claude Startup Webinars, the live monthly series for Claude Startups members, uses a two-part format for every session. A short presentation comes first. Live Q&A, meaning questions and answers, follows it. The Anthropic team and partners use this structure to go deep on one topic that startups are working through each month.